Multi-segment video pipelines in QuickDesign need `ffmpeg` and `ffprobe`, so the first thing `quickdesign init` does is a doctor check for them, which only warns and offers install hints when they are absent. Next comes installation of the bundled Claude Code skill to `~/.claude/skills/quickdesign/`, where existing files are protected unless the user passes `--force`. Last is the login, done by browser handshake or, as a fallback, by terminal paste. Any of these three parts of the @quickdesign/cli bootstrap can be skipped on its own.